A log of Claude's web searches needs the query, its results and a total, and a Messages API response that uses the web search tool supplies all three. The query is `input.query` on a `server_tool_use` block with `"name": "web_search"`. The results are in the `web_search_tool_result` block that follows, which repeats the call's `id`, for example `srvtoolu_01WYG3ziw53XMcoyKL4XcZmE`, in its `tool_use_id` field. The total comes from the usage data, at `server_tool_use.web_search_requests`:

```json
{
  "usage": {
    "input_tokens": 6039,
    "output_tokens": 931,
    "server_tool_use": {"web_search_requests": 1}
  }
}
```